**How are California's Medi-Cal manuals laid out, and is pharmacy in there?**

Pharmacy is handled separately. The state Medicaid policy checklist in the fraud-detection skill of Anthropic's anthropics/healthcare repository notes that pharmacy is carved out to Medi-Cal Rx. For the manuals themselves, the checklist says Medi-Cal organizes them into 26 communities and offers per-section PDFs at paths of this form, where `<slug>` is the section's short name:

```
/file/manual?fn=<slug>.pdf
```

The index URL it lists for California is `https://mcweb.apps.prd.cammis.medi-cal.ca.gov/publications`. Fetching with curl, the command-line download tool, returns 403 errors according to the same row, which means the server refuses those requests.